CallToolRequest is the message with which a Model Context Protocol (MCP) client asks an MCP server to run a specific tool with given arguments. The server returns the results in a CallToolResult. With an MCP server for GitHub, a CallToolRequest can lead the server to fetch repository data, which the client then receives in the CallToolResult.